An internal tool at a solar installer has a "remove upload" action. It calls the Compliance API's Delete file endpoint and then labels the upload as fully gone. A technician had attached a superseded wiring diagram to a Claude Enterprise chat that continued in a session in the cloud, and the developer wonders whether the label is accurate.

It overstates the result. Delete file leaves alone any copy of the file held in a chat's session in the cloud. Removing the chat reaches further: in the unified Claude experience, Delete chat deletes the sessions that were started for that chat. It stops there, so sessions that those sessions started are not deleted.

The tool can offer a second action that sends `DELETE /v1/compliance/apps/chats/{claude_chat_id}` and checks for `type` equal to `claude_chat_deleted`. That call also permanently removes the chat's messages and attached files, and it needs a Compliance Access Key with `delete:compliance_user_data`.